Starting small, once settings and spend have been agreed, is what an organization does after its security review of unified Claude and before extending it to everyone. Unified Claude is the combined chat and Cowork experience. In the Claude Academy collection for Enterprise Owners, admins and security teams, this step is stage three of four and carries the name "Set up and pilot."